Ingrid, an analyst, uses Claude Code with telemetry disabled. It used to ask her permission every time it read a page a colleague had published or edited a page's data, and her scheduled weekly report asked before publishing. Coworkers with telemetry on saw fewer prompts.

Those pages are artifacts, handled by the Artifact tool. Claude Code 2.1.295 (October 8, 2026) brought installs with telemetry disabled in line with other installs in two ways. The Artifact tool's permission prompts became the same five questions other installs get, instead of a prompt before each read of someone else's artifact and each data edit. Scheduled and Run now routine runs also began to publish new private artifacts, and update the user's own, without asking.

After updating, Ingrid should expect her weekly routine to publish or update her report with no confirmation step.